**Enabling `fallbacks` with cURL**

`fallbacks` in a Claude Messages API body lists a model that re-runs the request after a policy decline. It is a beta feature, so the call needs the header `anthropic-beta: server-side-fallback-2026-07-01`. Here Claude Fable 5.2 is the requested model and `claude-opus-4-8` is its fallback:

```bash
curl -s https://api.anthropic.com/v1/messages \
  -H "Content-Type: application/json" \
  -H "x-api-key: $ANTHROPIC_API_KEY" \
  -H "anthropic-version: 2026-10-21" \
  -H "anthropic-beta: server-side-fallback-2026-07-01" \
  -d '{
    "model": "claude-fable-5-2",
    "max_tokens": 16000,
    "fallbacks": [{"model": "claude-opus-4-8"}],
    "messages": [{"role": "user", "content": "Hello"}]
  }'
```